**Q: To keep my vulnerability-scanning sandbox lean, I dropped the message queue and the WAF. Does that skew results?**

It can, in both directions. Anthropic's guide "Using LLMs to secure source code" (May 27, 2026) says sandboxes need to be faithful enough to production. Excluding dependencies such as a queue or datastore can lead to under-reporting of bugs that may exist in production. Ignoring production defenses such as a WAF (web application firewall) or an auth gateway has the opposite effect: the model reports unexploitable findings that your production environment already mitigates. Removing the queue risks missed bugs, and removing the WAF invites reports that aren't exploitable in your real deployment.